**Allowed URI schemes for MCP icons**

An icon URI in the Model Context Protocol (MCP) specification 2026-07-28 is acceptable to a client only when it is an HTTPS or `data:` URI. Clients MUST reject icon URIs that use unsafe schemes and redirects, such as `javascript:`, `file:`, `ftp:`, `ws:` or local app URI schemes. Scheme changes and redirects to hosts on different origins must be disallowed as well.